**Claude gift subscriptions and mobile subscribers**

A Claude gift subscription cannot be redeemed while the recipient has an active Claude subscription through the iOS App Store or Google Play Store. The recipient needs to wait until that mobile subscription ends. The gift won't expire during the wait, and it can be redeemed once the mobile subscription is over. Redemption then takes place on the web, the only place gifts are redeemed.